An audiobook studio drafts long narration scripts with Claude in asynchronous bulk runs from Go. A developer there has the name of a beta she wants to turn on, but after searching the per-request settings beside the model and token limit, she still hasn't found a place to put it.

In the Claude Go SDK, the switch is on the struct that describes the whole batch. For the Message Batches API, beta features are enabled through the `Betas` field of `BetaMessageBatchNewParams`, used with `client.Beta.Messages.Batches`. The field is a slice of `anthropic.AnthropicBeta` values:

```go
Betas: []anthropic.AnthropicBeta{"output-300k-2026-03-24"}
```

This particular beta raises the `max_tokens` cap to 300,000 for batches on supported models. Claude Opus 5.6 and Claude Sonnet 5.6 are not among them, so she needs a supported model for it to apply.